Noor, a Microsoft 365 administrator at a construction group, has outgrown plain on/off switches for the Claude Office add-in. She wants rules that depend on conditions, and rules that allow as well as block.

The manifest key for that is `access_policies`, the IAM-shaped successor to `disabled_features`, the comma-separated list of locked features. It is a JSON array of allow/deny statements gating add-in features. It covers everything `disabled_features` does and adds conditions, allowlists and per-statement attribution.

Building one usually means fetching label GUIDs from Purview, so the recommended route is the claude-for-msft-365-install plugin's guided access-policies command. Noor then passes the result as one more manifest key:

```bash
access_policies='[{"effect":"deny","action":"addin.access","resource":{"type":"open_file","identifiers":[{"type":"mip_label_guid","equals":"<guid>"}]}}]'
```